**We've been sending Claude Tag the occasional request and it's been handy. Is it only for one-off asks, or is there guidance on doing more across the org?**

Claude Tag is not limited to one-off requests. Claude Academy's "Best practices for using Claude Tag" explains how to work with it across an organization and covers three areas:

- setting Claude Tag up where it has context
- writing a task that goes well
- moving from one-off requests to work that Claude Tag runs on its own

The third area addresses the step you are asking about. The guide appears in the collection "Building effective human-agent teams," under "Build a human-agent team with Claude Tag."